**How to lay out a prompt for sublease summaries**

*What goes into a good legal summarization prompt, and where does the contract itself belong?*

Anthropic's Python example, which defaults to Claude Opus 5.6, puts instructions first and the document text last. It lists the details to extract, joined by newlines, then requests bullet points nested in an XML header per section and shows one:

```python
details_to_extract_str = "\n".join(details_to_extract)

prompt = f"""Summarize the following sublease agreement. Focus on these key aspects:

{details_to_extract_str}

Provide the summary in bullet points nested within the XML header for each section. For example:

<parties involved>
- Sublessor: [Name]
// Add more details as needed
</parties involved>

If any information is not explicitly stated in the document, note it as "Not specified". Do not preamble.

Sublease agreement text:
{text}
"""
```

Here `details_to_extract` is your list of wanted points and `text` is the agreement. Two instructions cover the edges: anything not explicitly stated gets marked "Not specified", and "Do not preamble" asks for no introduction.